Only a check made with the device key method points to a specific trusted device in the Claude Compliance API activity feed (`GET /v1/compliance/activities`), so an entry whose `method` is `"webauthn"` has no such identifier. For device key checks, an id such as `"tdev_..."` names the device used in a `step_up_authentication_succeeded` activity or the device referenced in a `step_up_authentication_failed` activity. That id is held in the optional, nullable field `trusted_device_id`.